`client.beta.files.upload` is the Anthropic Python SDK call, in the beta namespace, that the Claude Cookbook's Slack data analyst bot uses to put a Slack attachment into the Files API so a Claude Managed Agents session can mount it. The bot first downloads the file from `url_private` with its bot token as a bearer credential. The MIME type defaults to `text/csv`.

```python
resp = requests.get(
    slack_file["url_private"],
    headers={"Authorization": f"Bearer {app.client.token}"},
    timeout=30,
)
resp.raise_for_status()
mime = slack_file.get("mimetype", "text/csv")
uploaded = client.beta.files.upload(
    file=(slack_file["name"], io.BytesIO(resp.content), mime)
)
```